A Word document added to a project on claude.ai shows no Microsoft Purview classification in the Compliance API, and the same is true of a PowerPoint file there. Both formats also come through unlabeled in a chat that has code execution turned off, as does text supplied by Claude connectors. What these examples share is that Claude gets the content only as text. Some content of that kind falls outside the Compliance API's Microsoft Purview sensitivity labels, a beta feature for Claude Enterprise organizations.